**Get RBAC Role with curl**

Get RBAC Role, the Claude API endpoint that retrieves a role-based access control (RBAC) Role by ID for Claude Enterprise organizations only, can be called from a shell with curl. The shell variable `$RBAC_ROLE_ID` supplies the role's ID in the URL, and `$ANTHROPIC_API_KEY` supplies the API key, which is sent as a Bearer token in the `Authorization` header.

```bash
curl https://api.anthropic.com/v1/organizations/rbac_roles/$RBAC_ROLE_ID \
    -H 'anthropic-version: 2026-10-21' \
    -H "Authorization: Bearer $ANTHROPIC_API_KEY"
```